**I have a working `client.beta.messages.create` call in Python. Which lines do I add so Claude summarizes old context automatically?**

You add three things for threshold compaction, the beta feature that summarizes older context at a token threshold: the beta flag, the edit, and an append that keeps the `compaction` block holding the summary.

```python
client = anthropic.Anthropic()
messages = [{"role": "user", "content": "Help me plan a data migration"}]

response = client.beta.messages.create(
    betas=["compact-2026-01-12"],
    model="claude-opus-5-6",
    max_tokens=16000,
    messages=messages,
    context_management={"edits": [{"type": "compact_20260112"}]},
)

messages.append({"role": "assistant", "content": response.content})
```

The trigger defaults to 150,000 input tokens. Check `max_tokens` too, because it caps the summary as well. On Claude Opus 5.6, use at least 16,000, or at least 64,000 with streaming at the `xhigh` or `max` effort level.